Students using a tutoring app built on the Claude API complain that it "hangs" after they press send. The developer, Omar, logs only the total time for each reply, and that figure does not show how long the screen stays empty.

The measurement that he lacks is TTFT, time to first token. A token is a unit of text that the model generates. As the evaluation set of the Claude Cookbook guide "Retrieval augmented generation" (July 2, 2024, written for Claude 3-era models) describes it, TTFT measures the time a model takes to generate its first token. It is one component of overall latency, not the whole of it, and it is particularly important for the responsiveness of interactive applications. Omar's tutor is such an application, so he should record TTFT separately, next to his total latency figure.